**Q: Tool names for actions in the Zapier connector for Claude?**

Five of the tools shown on the Zapier connector's Claude marketplace listing deal with actions, meaning the operations carried out in connected apps:

```
discover_zapier_actions
inspect_zapier_actions
enable_zapier_action
execute_zapier_read_action
execute_zapier_write_action
```

Execution is split across two tools, one with "read" in its name and one with "write." Watch the endings if you need the exact spelling: `discover_zapier_actions` and `inspect_zapier_actions` are plural, while `enable_zapier_action` and both execute tools are singular. The listing gives these tools by name only.